**Q: Is the MCP Core Primitives Working Group run entirely by Anthropic people? Who would I look for on GitHub?**

Leadership is shared between two organizations. The Model Context Protocol's Core Primitives Working Group has two Leads: Kurtis Van Gent of Google, whose GitHub handle is @kurtisvg, and David Soria Parra of Anthropic, who is @dsp-ant. Each also champions one of the group's work items. Kurtis Van Gent is the champion for tool result shape, and David Soria Parra is the champion for tool result stability. In the initial charter of 2026-11-11, both Leads' terms were marked "To be confirmed," as was the champion for the third item, tool result audience.